`rules.create`, reached in the Anthropic Python SDK as `client.organization.federation.rules.create(...)`, adds a Workload Identity Federation (WIF) rule that binds an issuer to a service account. Anthropic's example passes seven arguments: `name`, `issuer_id`, `match`, `target`, `workspace_id`, `oauth_scope` and `token_lifetime_seconds`. The call authenticates with an `org:admin` OAuth token.

```python
import anthropic

client = anthropic.Anthropic()

rule = client.organization.federation.rules.create(
    name="gha-deploy",
    issuer_id="fdis_01ABCDEFabcdef0123456789XY",
    match={
        "subject_prefix": "repo:my-org/my-repo:ref:refs/heads/main",
        "claims": {"repository_owner": "my-org"},
    },
    target={
        "type": "service_account",
        "service_account_id": "svac_01ABCDEFabcdef0123456789XY",
    },
    workspace_id="wrkspc_01JwQvzr7rXLA5AGx3HKfFUJ",
    oauth_scope="workspace:developer",
    token_lifetime_seconds=600,
)
```